The `claude-api` skill, Anthropic's open-source Agent Skill for building with the Claude API, covers eight languages: Python, TypeScript, C#, Go, Java, PHP, Ruby and cURL. This coverage applies to both surfaces that the skill documents. Each of the eight has material for the Messages API and also for Claude Managed Agents, which is in beta.